**I mostly use Claude Code through Remote Control and cloud sessions. I assume I can't switch output styles from there and need a local terminal. Right?**

That assumption is out of date. Claude Code 2.1.269 added the `/output-style [name]` command, which lists output styles and switches between them. The release note says that it works over Remote Control and in cloud and other headless sessions, so a local terminal isn't required. The command's form is:

```
/output-style [name]
```

The part in square brackets stands for the name of an output style. One slash command covers both jobs, seeing which styles exist and changing to a different one.